**Q: I really don't want to drop a settings file into every WSL distribution our staff create. Can I control Claude Code in WSL from the Windows side for Claude for Government?**

Yes. Add one key to the machine-level Windows policy or file that already holds Claude Code's managed settings, alongside the other keys:

```json
"wslInheritsWindowsSettings": true
```

The Windows location is either `C:\Program Files\ClaudeCode\managed-settings.json` or the `Settings` value under `HKLM\SOFTWARE\Policies\ClaudeCode`. With the key present, Claude Code inside Windows Subsystem for Linux (WSL) reads the Windows settings first and needs no file inside the distribution. Without it, Claude Code in WSL reads `/etc/claude-code/managed-settings.json` inside each distribution. Claude Code is in early access in Claude for Government.